During a code review at an education startup, Daniel spots a cleanup script that removes items from agent sessions. It sends a credential and nothing else, and he wants to know which version and beta values a reference request carries.

The script calls the Claude API's Delete Session Resource endpoint, a beta endpoint for Managed Agents. Anthropic's example requests for it send two headers together:

```bash
-H 'anthropic-version: 2026-10-21' \
-H 'anthropic-beta: managed-agents-2026-04-01'
```

The same pair appears in the examples for `api.anthropic.com`, for Claude Platform on AWS and for Google Cloud (Anthropic managed), even though the URLs and authentication differ among them. Both headers are listed as optional for the endpoint. Daniel asks the author to add both to the `DELETE /v1/sessions/{session_id}/resources/{resource_id}` request so that the script matches those examples.